A locked-down CI job can have Claude Code refuse any call that would need a permission prompt. In such a non-interactive `claude -p` run, tools pre-approved through `--allowedTools` mostly keep working, although certain calls are refused even when an entry covers them. The refusal is not absolute either, because an installed mod remains able to approve some calls that would have prompted. The permission mode with this deny-by-default behavior is `dontAsk`, and you turn it on with `--permission-mode dontAsk`.